**Anthropic's Verification Portal**

The Verification Portal is where an organization sees which Anthropic verification programs are available to it and applies for them. Anthropic offers several such programs. One example is the Cyber Verification Program (CVP), and another kind is access to models that might not be generally available. Applying is only the first step: Anthropic issues the program to the organization after the application is approved.